A speaker count that stays the same after a new speaker is added may be a hardcoded total, a static number entered in the cell. When this happens in a spreadsheet that Claude built, the fix is a follow-up message asking Claude to rebuild the affected sections so that everything recalculates as speakers or session types change. The request can name the kind of dynamic formulas wanted, such as `=COUNTIF()` and `=SUMIF()`.